Two different prompts get reread in a long conversation that uses the Claude API's beta advisor tool: the executor model's conversation, and the transcript shown to the advisor model on each consultation. Each has its own cache, and the two are independent. For the first, put a `cache_control` breakpoint after the `advisor_tool_result` block in a later request, exactly as for other content. That is executor-side caching. For the second, set `caching` on the advisor tool definition, which enables advisor-side caching.